Enterprise value is reached in two steps on the cost of capital sheet of one Anthropic valuation template. First come its components: price times shares yields market cap, and total debt minus cash yields net debt. Their sum is then the enterprise value, written `Enterprise Value = Market Cap + Net Debt`, alongside `Market Cap = Price × Shares` and `Net Debt = Total Debt - Cash`. These are the capital structure formulas that the `dcf-model` skill, found in the model-builder plugin of the anthropics/financial-services GitHub repository, lists among its key WACC (weighted average cost of capital) formulas.